**An employee left and I removed them from our Claude organization. That cuts off their Claude-issued connector access everywhere, right?**

Only partly. Under Claude-issued auth (beta, part of Enterprise-managed auth on Team and Enterprise plans), Claude signs only for current members, so removal stops it from signing that person in to connected services. Access a service has already granted lasts until it expires. You also need to remove the person from each connected service, and do it before their email address is reused. Users are matched by email, so a new person given that same address could otherwise be signed in to the former employee's old account.